**I train staff on AI tools and I'm deciding whether to assign Claude Academy's "What does AI know about me?" video. What does it show?**

The video traces the route taken by information that a person shares with an AI. It identifies four places where that information can end up and shows how the details travel through them. Along that route, some shared information lasts only as long as the conversation, some persists inside the product, and a little could reach further. At 5 minutes long, it suits staff who want to know where their details go after they type them in.